# Decision guide: which tool explains a Claude prompt cache miss

Three tools help diagnose prompt caching on the Claude API, and they answer different questions. The `usage` fields are token counts in the response. A payload diff compares logged request bodies. Cache diagnostics makes that comparison server-side after opting in with a `diagnostics` object on every request, on platforms that offer it.

**To learn whether the prefix broke, use `usage`.** A cache read can land only at a position where some earlier request wrote a breakpoint (a `cache_control` position). When the prefix changes, reads collapse, frequently to zero. The count therefore signals a break without pointing to the byte that caused it.

**To learn where it broke, use a diff or diagnostics.** If `cache_read_input_tokens` remains zero over repeated requests whose prefixes ought to match, some input is invalidating the cache silently. Comparing the rendered prompt bytes of two requests exposes it.

**When writes approach the full conversation size each time, pause before diffing.** A large `cache_creation_input_tokens` on every request may mean the prefix is rewritten ahead of the breakpoint, but two other explanations are invisible to both a diff and diagnostics:

| Question to ask first | What a yes means |
|---|---|
| Is thinking enabled on a model that strips thinking blocks from prior turns? | The cache is invalidated server-side, producing repeated writes that neither tool can trace. |
| Does a single turn add more than 20 positions, with parallel tool-call runs counted as one? | The previous entry has left the 20-block lookback window in which it could be found. |

Both questions can be answered from the model and the shape of the turns. With two answers of no, proceed to the payload diff or to cache diagnostics.